**I want my app to know how many items an MCP tool returned. Do I have to parse the text output?**

Check `structuredContent` first. That field of an MCP tool result holds data that the application can use directly. The TypeScript client in the "Build an MCP client" tutorial shows this exact case: after `callTool` returns, it tests whether the structured content is an array and, if so, adds the item count to the lines shown to the user.

```typescript
if (Array.isArray(result.structuredContent)) {
  finalText.push(
    `[${toolUse.name} returned ${result.structuredContent.length} items]`,
  );
}
```

In this snippet `result` is the MCP tool result, `toolUse` is Claude's request for the tool, and `finalText` collects the client's output. When the field isn't an array, no count is reported.